**Beyond the usual variant callers, does nf-core/sarek have anything for copy number changes? And how do I get my variants annotated?**

It covers both. Under the heading of CNV (copy number variation) callers, the sarek 3.7.1 reference in Anthropic's Bio-Research plugin lists three tools: `ascat` for copy number, `controlfreec` for CNV detection, and `tiddit` for SV (structural variant) calling.

Annotation has two listed tools. One is `snpeff`, described as functional annotation, and the other is `vep`, the Variant Effect Predictor. All five names are values for the `--tools` parameter, which takes a comma-separated list, as in the reference's germline example:

```bash
--tools haplotypecaller,snpeff
```